"We're only putting the previous version back, so the backup won't come into it." With that reasoning, the lead engineer of a dental-supply ordering assistant plans to leave file retention alone while rolling back self-hosted Claude Managed Agents to 0.18.0.

The plan has a gap. A redeploy runs the old release on the migrated database, but the old release may refuse that database, and the rollback then turns into a restore from backup. After any restore, idle cleanup, which deletes an idle session's `/workspace` files after a set time, can remove files that are still needed. Idle cleanup should therefore be off for every rollback, whichever method is intended.

The engineer edits both the old release's files and the new release's files, so cleanup stays off no matter which release starts. The setting is `dispatcher.retentionDays` on Kubernetes and `CMA_SANDBOX_WORKSPACE_KEEP` on Docker Compose, each changed to `0`.